To find out who belongs to a particular RBAC Group, a Claude Enterprise organization sends a GET request to `/v1/organizations/rbac_groups/{rbac_group_id}/members`, with the group's ID in place of `{rbac_group_id}`. The restriction to Claude Enterprise applies to the whole RBAC Groups API, of which this operation is one part. In the Claude API, the beta operation that answers this request is named List RBAC Group Members.